The `skill-creator` skill in anthropics/claude-plugins-official makes it Claude's job to figure out where the user stands in the skill-creation process and jump in at that point. A user who says "I want to make a skill for X" gets help narrowing the idea, drafting, writing test cases and running prompts. One who already has a draft can go straight to the eval/iterate part of the loop, where the skill is tested and revised. A user who does not want to run evaluations can skip them and work with Claude informally.